**When a late notification counts as missed**

Resource notifications can still be on their way when an MCP Inspector `--load-subscribe` run ends, so the subscribed sessions keep a short grace period before the tally is closed. Anything that fails to arrive within it is missed. That period lasts two seconds unless changed with `--load-subscribe-wait`. To see the outcome, look for the expected count per subscriber (`updates`), `delivered`, `missed`, `sessionsMissed`, `unexpected`, `deliveryMs` and the setup timings `connectMs` and `subscribeMs`, all of which the summary groups under `fanout`.